A request with no `cache_control` marker anywhere receives no automatic caching of server tool results from the Claude API. Include at least one marker, and the behavior changes: when web search, web fetch, code execution or another server tool is used, its result is marked for caching before the agentic loop continues. Subsequent iterations inside that request skip reprocessing the growing prefix and read it from cache. The API places this automatic breakpoint itself.